**Q: Coming from pixel-only automation, I figured every click in Claude's browser use tool needs coordinates. Right?**

Not so. All five click members of `browser_toolset_20260801` on the Claude API take a `target` of type `Target`, which is either a coordinate or a reference to a page element, such as `ref_2`. The five are `left_click`, `right_click`, `middle_click`, `double_click`, and `triple_click`; the last typically selects a line or paragraph. Each also accepts an optional `modifiers`, a chord held down for the duration of the click (`"shift"` or `"ctrl+shift"`, for example), and an optional `tab_id` that defaults to the active tab. Since your application performs the clicks in its own browser, its handlers need to resolve both kinds of target and validate coordinates against the viewport, which the API doesn't do.